**Q: Which npm package do I install to get the S3 or Postgres session store for the TypeScript Claude Agent SDK? I can't find it in the SDK's exports.**

There isn't one. The S3, Redis and Postgres adapters for `SessionStore`, the interface that lets the SDK keep session transcripts in your own backend, are reference implementations. They sit in the `anthropics/claude-agent-sdk-typescript` repository under `examples/session-stores/`. They are not published to npm, and they are not part of the `@anthropic-ai/claude-agent-sdk` package, which is why the exports don't include them.

Keep their status in mind before relying on them. The repository's CI neither builds nor tests them, and they are not maintained as production code. Treat them as a starting point that you copy into your own project.